Searching for related bug reports or known issues, and filing a ticket after the fix is identified, are two actions that a `/debug` session can include. The Engineering plugin in Anthropic's knowledge-work-plugins repository assigns both to Claude on the condition that a project tracker is connected. The debug skill names that connector with the placeholder `~~project tracker`.